**Q: Can't find the restore call for memory versions. How do I roll back?**

No dedicated restore endpoint exists for Claude Managed Agents memory stores (beta). A rollback takes two steps: retrieve the memory version you want (the immutable snapshot saved at an earlier change), then write its `content` back with a memory update. In the Python SDK:

```python
version = client.beta.memory_stores.memory_versions.retrieve(
    version_id,
    memory_store_id=store.id,
)
client.beta.memory_stores.memories.update(
    mem.id,
    memory_store_id=store.id,
    content=version.content,
)
```

When the parent memory has been deleted, use `client.beta.memory_stores.memories.create()` with a `path` and the version's content for the second step. That works provided the version is still retained, and past versions might be removed after 30 days.